**`mcp_server_name` and the value it takes**

`mcp_server_name` is the field of an `mcp_toolset` entry, in an agent's `tools` array, that says which Model Context Protocol server the toolset belongs to. In Claude Managed Agents (beta), its value must equal the `name` given to that server in `mcp_servers`. The SDK spellings are `mcpServerName` for Java and PHP, `McpServerName` for C#, and `MCPServerName` for Go. The same name appears on MCP tool events in the session event stream.

```json
{"type": "mcp_toolset", "mcp_server_name": "github"}
```